A data analyst at a retail chain spends part of each week in BigID and does her writing and planning with Claude. She wants to explore and act on her company's data from Claude, and she wonders whether she has to find a connection and task instructions separately.

The BigID plugin packages both. It is listed on the Claude marketplace at claude.com/marketplace/plugins/bigid, and it includes the official BigID MCP connector, which links to BigID's service, together with a set of skills, each built for a particular BigID task. The listing describes the skills as optimized and says they help users explore, manage and act on their data. To get the plugin, she opens the listing page and selects "Add to Claude."